One organization per user profile is the limit in Anthropic's Verification Portal. An end customer who tries to link a Claude Platform user profile that's tied to another Anthropic organization reads **This partner profile is already linked to a different organization**, and no link is made. Resolving it takes two steps, the second being a new enrollment link from your platform. The first belongs to an admin or owner of the organization that holds the profile now, who unlinks it under **Linked accounts**.